**`RequestMetaObject` in MCP**

`RequestMetaObject` is the type of a request's `_meta` field in the Model Context Protocol (MCP) 2026-07-28 schema. It extends `MetaObject`, the general type for `_meta` contents, with five request-specific keys. The protocol version and the client capabilities are required. The progress token, the client info and the log level are optional, and the log level key is deprecated as of 2026-07-28.

```typescript
interface RequestMetaObject {
  progressToken?: ProgressToken;
  "io.modelcontextprotocol/protocolVersion": string;
  "io.modelcontextprotocol/clientInfo"?: Implementation;
  "io.modelcontextprotocol/clientCapabilities": ClientCapabilities;
  "io.modelcontextprotocol/logLevel"?: LoggingLevel;
  [key: string]: unknown;
}
```